"Stochastic Crystallization" is one of the example philosophies in the algorithmic-art skill from Anthropic's anthropics/skills repository. Its idea is random processes crystallizing into ordered structures. The algorithmic expression uses randomized circle packing or Voronoi tessellation. It starts with random points and lets them evolve through relaxation algorithms, with cells pushing apart until they reach equilibrium. Color is based on cell size, neighbor count, or distance from center.